When Messages API calls on the Claude API that used to succeed begin returning `not_found_error` with status 404, check the lifecycle state of the model named in the request. Anthropic regularly withdraws older Claude models, and a withdrawn model no longer serves requests, unlike a deprecated one, which remains functional. This error is the Messages API's response once the model has reached the Retired state.